# Predict the result: four `multiagent` values sent at agent creation

Each value below is passed as `multiagent` when creating an agent in Claude Managed Agents (beta header `managed-agents-2026-04-01`). The `multiagent_20261001` block has three members: `workflows` controls dynamic workflows, `subagents` controls the roster and direct delegation, and `advisor` sets a model the agent consults mid-turn. Decide what happens before reading each answer.

**A.**
```python
{"type": "multiagent_20261001"}
```
All three members are omitted, so each takes its creation default. `workflows` and `subagents` are enabled, and `advisor` is disabled.

**B.**
```python
{"type": "multiagent_20261001",
 "workflows": {"type": "enabled", "inline_agents": {"type": "disabled"}}}
```
The API answers with a 400. The workflow is barred from defining agents of its own, and `workflows.predefined_agents` offers it none.

**C.**
```python
{"type": "multiagent_20261001",
 "subagents": {"type": "enabled", "predefined_agents": [],
               "inline_agents": {"type": "disabled"}}}
```
This is a 400 as well. The same rule covers `subagents`: with `inline_agents` disabled, the roster in `subagents.predefined_agents` must hold at least one agent.

**D.**
```python
{"type": "multiagent_20261001",
 "advisor": {"type": "enabled", "model": ...}}   # ... stands for the advisor model
```
The agent gets an advisor, and this is the only correct placement on this type. The advisor is a member of the block, beside `workflows` and `subagents`, and never a `{"type": "advisor"}` entry in `subagents.predefined_agents`. Notice what the omissions do: `workflows` and `subagents` both come up enabled. An agent that should have an advisor and delegate nothing needs both members written as `{"type": "disabled"}`.

None of the four applies to Amazon Bedrock, where `multiagent` takes only the `coordinator` type and advisor models are not available.